Three packages contribute classes when Claude Java SDK code sends a PDF on disk to the Claude Files API and cites it in a document block. The upload's parameters and result come from `com.anthropic.models.files`, the document block comes from `com.anthropic.models.messages`, and the path helper comes from `java.nio.file`. That makes four imports in total, shown here with the header-free calls that work on SDK 2.56.0 or later.

```java
import com.anthropic.models.files.FileMetadata;
import com.anthropic.models.files.FileUploadParams;
import com.anthropic.models.messages.DocumentBlockParam;
import java.nio.file.Paths;

FileMetadata meta = client.files().upload(
    FileUploadParams.builder()
        .file(Paths.get("/path/to/doc.pdf"))
        .build());

DocumentBlockParam doc = DocumentBlockParam.builder()
    .fileSource(meta.id())
    .build();
```